**Does the `ant` CLI support MCP Tunnels?**

*Question:* I work with MCP servers a lot and heard about MCP Tunnels. My `ant` install is 1.17.0 from early July 2026. Should it already know about them?

*Answer:* Not at that version. API support for MCP Tunnels, where MCP is the Model Context Protocol, was added to Anthropic's `ant` CLI (anthropics/anthropic-cli) in version 1.18.0, released on 2026-07-16. Your 1.17.0 came out on 2026-07-10, six days earlier, and its listed feature was support for dreaming. Upgrading by one minor version, to 1.18.0, gets you to the release that introduced MCP Tunnels support.